**I used to start cloud sessions from the Desktop app, and since our company moved to ZDR they're blocked. The unified Chat and Cowork experience is gone too. Are these two separate bugs?**

Neither is a bug, and they share a cause. When a Claude Code organization on Claude for Enterprise has Zero Data Retention (ZDR), cloud sessions are turned off, including ones launched from the Desktop app. A cloud session needs its session data stored server-side, and that data includes the conversation history with prompts and completions. The unified Chat and Cowork experience requires cloud sessions, so ZDR disables it as well.